A solo app maker has a familiar complaint: generated code looks finished, then fails to compile, or the new feature was never hooked into the app, or a setting somewhere still has to be switched on. He wants to know what is checked for him and what stays his job.

The Wix plugin for Claude divides the work this way. It handles three things automatically: extension registration, TypeScript validation and build checks. Some steps can still be manual, and the plugin surfaces them at the end of each task. The example its listing gives is enabling capabilities in the Wix dashboard.

After asking Claude for a feature in his Wix CLI app, he should read the end of the task for any manual steps and carry those out himself.